Before wiring Claude into a podcast show-notes generator, an engineer wants a quick test from the terminal, with US-only routing and no SDK installed. She had started writing her own script to sign AWS requests.

cURL can sign the request itself through `--aws-sigv4`. On Amazon Bedrock's `bedrock-runtime` endpoint, the model ID `us.anthropic.claude-opus-5-6` selects Claude Opus 5.6 on the US regional endpoint (CRIS), which routes traffic through that geography. The `us-west-2` region is one that the `us.` prefix covers.

```bash
curl https://bedrock-runtime.us-west-2.amazonaws.com/model/us.anthropic.claude-opus-5-6/invoke \
  --aws-sigv4 "aws:amz:us-west-2:bedrock" \
  -u "$AWS_ACCESS_KEY_ID:$AWS_SECRET_ACCESS_KEY" \
  -H "x-amz-security-token: $AWS_SESSION_TOKEN" \
  -H "content-type: application/json" \
  -d '{
    "anthropic_version": "bedrock-2023-05-31",
    "max_tokens": 1024,
    "messages": [{"role": "user", "content": "Hello, world"}]
  }'
```

The `-u` option passes her access key ID and secret key joined by a colon. The session token travels in the `x-amz-security-token` header, and `content-type` declares a JSON body. The region appears twice, in the hostname and in the signing string.